**Compliance API project delete returned `invalid_request_error`. I've checked the URL and ID repeatedly and they look fine. What's wrong with my syntax?**

Possibly nothing. Look at the HTTP status code, because the Compliance API uses the type `invalid_request_error` for both 400 Bad Request and 409 Conflict, and `error.type` alone cannot tell you which one you received.

A 409 means the request was well-formed and authorized but conflicts with the current state of the resource. For example, `DELETE /v1/compliance/apps/projects/{project_id}` returns 409 for a classic project that still has chats attached. Editing the request won't help there: resolve the conflict, such as by deleting or detaching those chats, and then retry. A 400 usually means the request itself needs fixing before you resend it.